A wage-and-hour lawyer cannot use a bare back-pay figure, so Claude is directed to lay out the formula and every input alongside the result. The FLSA regular rate is computed by adding straight-time wages, non-discretionary bonuses and other non-excluded compensation, then dividing the sum by total hours worked:

```
Regular rate    = (straight-time wages + non-discretionary bonuses + other non-excluded comp) ÷ total hours worked
```

This show-your-math requirement belongs to wage-hour-qa, a skill in the employment-legal plugin of Anthropic's claude-for-legal repository.